"Half of this job is shell work and half is arithmetic," wrote the developer of a podcast production tool. Each episode arrives as a folder of transcript and timestamp files. Claude has to list and rename them, then compute how long each guest spoke. The developer assumed this meant two separate runners, one for terminal commands and one for scripts.

One tool on Claude Platform covers both halves. The code execution tool accepts two languages, Python and Bash, and runs either one inside its sandboxed container. Bash suits the listing and renaming, while Python suits the speaking-time calculation. The tool's stated uses are analyzing data, generating files and iterating on solutions, so writing out a summary file for each episode also falls within its scope.